**Why an MCP tool result shows only a placeholder**

If a `tool_result` block for a long MCP tool call holds a placeholder, Claude Code may have moved that call to the background. An app using the TypeScript Agent SDK shouldn't treat the placeholder as the answer, because the call's actual result is delivered as a background task notification. Keep the ID of the call, watch for an `SDKTaskNotificationMessage`, and pair the two through `tool_use_id`.

```typescript
const pendingCalls = new Set<string>();

function onTask(message: SDKTaskNotificationMessage) {
  if (message.tool_use_id && pendingCalls.has(message.tool_use_id)) {
    console.log(message.status, message.summary);
  }
}
```